**Q: My MCP server asked for two things and the client sent back one. Fail the call?**

If the missing item is necessary to process the request, ask for it again instead. Model Context Protocol SEP-2322 (Multi Round-Trip Requests, Final, created 2026-02-03) says that when a client omits information requested in earlier `inputRequests` and the server needs it, the server SHOULD respond with a new `InputRequiredResult`. That is a result with `"resultType": "input_required"` whose `inputRequests` field requests the data.

The rule applies only when the information is needed for processing. A `JSONRPCErrorResponse` is meant for protocol errors such as malformed JSON, an invalid schema or internal server errors. Because the SEP records the design at acceptance, check the current MCP specification for updates.